# Annotated log: one Claude API turn spread over two requests

This log follows an agent on `claude-opus-5-6` with two tools. `get_weather` is a client tool, which the application runs. Web search is a server tool, which runs on the API side.

**Entry 1: response received.** The `assistant` message's content array holds three blocks: a `text` block, a `tool_use` block for `get_weather`, and a `server_tool_use` block for a search that Claude called directly. No result block for the search is present.

*Note.* Claude's tool calls sit in `assistant` messages beside its generated content. A `server_tool_use` block without a result block marks an incomplete call, and the result comes in a later response.

**Entry 2: request sent.** The earlier messages are kept, the response's `content` is added unchanged as an `assistant` message, and this JSON message follows:

```json
{
  "role": "user",
  "content": [
    {
      "type": "tool_result",
      "tool_use_id": "toolu_01A09q90qw90lq917835lq9",
      "content": "15 degrees"
    }
  ]
}
```

*Note.* The role is `user` because the Claude API has no `tool` or `function` role for results. The message holds the client tool's `tool_result` block and nothing more, and the `tools` array matches the first request. Text after the result would end the turn early, and for a directly called server tool the request would fail with a 400 error that names the unresolved tool.

**Entry 3: response received.** The first block is the search's result block.

*Note.* The API ran the pending search while handling the request in entry 2. That ordering applies to a server tool that Claude called directly.